Concentration and regional shifts in a company's revenue appear in the segment note, one of the financial-statement notes under ASC 280, and the primary statements do not carry that breakdown. One way to find it with `edgartools` is to take `filing.text()` and look for "Segment Information", "revenue by geographic" or "Disaggregation of Revenue". The Research Desk workshop's `edgartools-sec-data` skill tries them in that order, stops at the first match and prints the 3,000 characters that begin there. For one marker, with `filing` as a filing object:

```python
text = filing.text()
idx = text.find("Segment Information")
if idx != -1:
    print(text[idx : idx + 3000])
```